An Enterprise Admin API key with the `write:claude_tag` scope can expand what Claude reaches on the network. Through the Claude Tag API, a beta for Claude Enterprise organizations only, its holder can allow hosts in a Claude Tag Bundle and can delete block entries, the rules that refuse Claude's requests to a host. Who added a block entry makes no difference. The exception is a read-only entry, which the API can't update or delete. Keep the group of people who hold such a key limited.